**Only selected roles** suits a trial of Claude Enterprise Inference hooks on part of an organization. Switch on **Limit by role** and clear out any excluded roles, since an organization uses exclusions or selected roles but never both. Then choose this value for **Inspect** and pick roles in the dialog box that opens. Later additions and removals happen in the role selector under **Inspect**. If you are set to **Owner** or **Primary owner**, your own requests won't be sent to the AI security server in this mode.